**Q: What do I get for each individual email when I run `/email-sequence`?**

For every email in a sequence, the email-sequence skill in Anthropic's Marketing plugin (knowledge-work-plugins repository) calls for seven elements:

1. Subject line
2. Preview text
3. Email purpose
4. Body copy
5. Primary CTA (call to action)
6. Timing
7. Segment/condition notes

The email purpose is limited to a single sentence. It explains why the email exists and what it moves the recipient toward. The segment/condition notes record who receives that email and who skips it, and the timing says when it goes out.